When several teams close candidates, offers stay consistent if recruiters and hiring managers all work from one offer template, one email tone, and one branded deck layout. Claude Cowork can hold those standards in a skill you create yourself, so everyone's offer artifacts reach equal quality. The step that spreads them is sharing that skill, for example `/offer-package`, with teammates.